After submitting a large group of wine tasting notes to Claude for rewriting, a wine shop's PHP script sleeps for a fixed stretch that the developer guessed at, then tries to fetch the output. The guess has no link to whether the work is actually done.

The Message Batches API, which processes a group of message requests submitted together, reports progress on the batch itself. In the Claude PHP SDK, the script should poll `$client->messages->batches->retrieve($batch->id)` until `processingStatus === 'ended'`, and only then read results:

```php
while ($client->messages->batches->retrieve($batch->id)->processingStatus !== 'ended') {
    sleep(30); // interval chosen by the developer
}

foreach ($client->messages->batches->resultsStream($batch->id) as $entry) {
    // handle each tasting note by $entry->customID
}
```

An ended batch can still contain entries that did not succeed. Each entry's `$entry->result->type` is `'succeeded'`, `'errored'`, `'canceled'` or `'expired'`, so the script checks it per note.